**`AssistantMessage`, `TextBlock` and `ResultMessage` in the Python Claude Agent SDK**

`AssistantMessage` carries the agent's reply in `message.content`, where each `TextBlock` exposes readable text as `block.text`. `ResultMessage` carries `message.subtype`, such as `success`, and `message.total_cost_usd`. Check that `total_cost_usd` is not `None` before formatting it. Testing messages with `isinstance` lets Python Claude Agent SDK code print only these human-readable parts, ending with a line like `[done: success, cost: $0.0042]`.

```python
from claude_agent_sdk import AssistantMessage, ResultMessage, TextBlock


def print_response(message):
    if isinstance(message, AssistantMessage):
        for block in message.content:
            if isinstance(block, TextBlock):
                print(block.text)
    elif isinstance(message, ResultMessage):
        cost = (
            f"${message.total_cost_usd:.4f}"
            if message.total_cost_usd is not None
            else "N/A"
        )
        print(f"[done: {message.subtype}, cost: {cost}]")
```